**McpOauthValidate: method, path and target**

McpOauthValidate is the credential operation in Claude Managed Agents (beta) that validates an MCP OAuth credential. Its target is the OAuth form of MCP credential, which has auto-refresh; the other form that a vault stores is the static bearer token. The request is a `POST` that names both the vault and the credential inside it:

```
POST /v1/vaults/{vault_id}/credentials/{credential_id}/mcp_oauth_validate
```